**Connect an AWS role**, under **Cloud roles** on Claude Tag's **Federated agent access** page, doubles as a way to preview bundle choices before removing an authorization server. Its dialog offers the same bundles as the one for connecting a server. Open it, look for the server's bundle in the **Access bundle** list, then click **Cancel** without connecting anything. If the bundle isn't listed, or the dialog shows no list, the server has to go into another bundle when you connect it again.